A single private Model Context Protocol (MCP) server can serve both the agents you build on Claude Platform and your organization's claude.ai users on Claude Enterprise. Doing so takes two rounds of setup. You obtain access separately for the two products, and you create two MCP tunnels, one in Claude Enterprise and one in Claude Platform, where tunnels are a research preview.